**Worked example: a reseller agreement under the saas-msa-review skill**

Suppose an in-house lawyer submits a SaaS reseller agreement for review with the commercial-legal plugin from Anthropic's claude-for-legal repository. The saas-msa-review skill directs the work as follows.

The company's side has to be settled before any playbook is applied. It is usually obvious: buying a vendor's platform is purchasing-side, and being the SaaS vendor is sales-side. A reseller arrangement, like a white-label deal, is one of the unclear cases, so Claude is told to ask: "Which side is [company] on for this agreement — vendor or customer?" The lawyer answers customer. Claude reads `### Purchasing-side playbook` rather than `### Sales-side playbook` and notes the side in the output for the reviewer.

Next Claude looks under `## Playbook`, in the purchasing side, for `SaaS positions`. Teams use that section for their positions on auto-renewal notice windows, acceptable price escalators, data export rights, SLA thresholds, subprocessor approval rights and deprecation notice. The skill supplies no defaults, since the right numbers depend on deal size, vendor leverage and the team's risk tolerance.

Say the draft lets the vendor keep anonymized derivatives and the team's CLAUDE.md is silent on that term. Claude asks for the team's position, records the reply in `~/.claude/plugins/config/claude-for-legal/commercial-legal/CLAUDE.md` and continues.

Suppose also that the draft names a governing law other than the one recorded in CLAUDE.md. The playbook positions assume the recorded law, so Claude flags the mismatch and warns that the analysis may not transfer as written. The same flag would apply to a deal spanning jurisdictions with statutory overrides, for example one with EU-based users or California consumers.